**Switching models or replaying a conversation on Claude Sonnet 5.6**

An application that saves conversations and later replays them must watch which account it uses. In a Messages API migration to Claude Sonnet 5.6 from Claude Haiku 4.5, Sonnet 4, Sonnet 4.5, Sonnet 4.6, or Sonnet 5, the replay goes through the same account that generated the conversation. A second case applies whatever model you started from. If the model changes during a conversation, the request should carry the full history.